Claude Code: Continue After Reload is a setting in the Claude Code VS Code extension, added in version 2.1.274 (September 17, 2026). It turns off a behavior introduced in that release, in which the step that a window reload interrupted is continued and labeled in the chat. A second setting from the same version, `claudeCode.lockEditorGroups`, lets you stop Claude from locking the editor groups it opens in.